# Worked example: turning a department's requests into keys

An IT administrator runs Claude Desktop on 3P (third-party) through the Admin Console and receives four requests from a department head. The job is to find the managed-configuration keys involved and confirm that each one works with Admin Console deployments.

*"Let people see roughly what their usage costs."* The matching key is `inferenceModelPricingEnabled`, shown in the app as Show estimated cost. The administrator notes two related keys, `inferenceModelPricing` (Model pricing) and `inferenceModelPricingMultiplier` (Price multiplier). These three are filed under Connection.

*"Define which folders and hosts are allowed."* Under Capabilities, `allowedWorkspaceFolders` is Allowed workspace folders and `allowedEgressHosts` is Allowed egress hosts. The same network and file access group holds `blockReadsOutsideWorkingDirectories` (Block reads outside working directories) and `skipWebFetchPreflight` (Skip WebFetch domain check).

*"We want projects and scheduled tasks."* The administrator selects `projectsEnabled` (Allow projects) and `scheduledTasksEnabled` (Allow scheduled tasks), then records `managedProjects` (Managed projects) and `projectCoordinatorEnabled` (Project coordinator) as follow-up questions. All four are Capabilities keys.

*"Give everyone the same default shortcut for Quick Entry."* That setting is `quickEntryDefaultShortcut` (Default Quick Entry shortcut). Quick Entry has two further Capabilities keys: `quickEntryScreenshotsEnabled` (Allow screenshots of the screen and other apps) and `quickEntryFileSharingEnabled` (Allow sharing files open in other apps).

The final check finds that all fourteen keys carry the "Admin Console" badge, the marker for keys that also work with that deployment type.